Audience Strategies, the company that researches the annual "State of Electronic Music" report on the UK sector, spent less time on each interview and covered more ground once it used Claude. According to Anthropic's case study, interview preparation and analysis fell from 2 hours to 25 minutes per interview. The same case study says that the report covered 30% more topics than previous reports.